# Briefing: How Anthropic Presents Claude for AI Agents

**Subject.** Anthropic's AI agents solutions page (claude.com/solutions/agents) sets out the company's case for building agents on Claude and names the tools it offers for the job.

**The central claim.** Anthropic presents Claude as a model for building AI agents that "plan, act, and collaborate more effectively." It also promises "superior reasoning and human-quality responses." These are Anthropic's own descriptions, and they name no particular model version.

**The competitive claim.** Under the heading "Leading model for AI agents," Anthropic states that Claude is more advanced than other AI agents in scenarios from customer support to coding.

**The collaboration claim.** A second heading reads "AI agents with a human touch." There Anthropic credits Claude's conversational style with leading to true collaboration between AI agents and their users.

**The tools.** Anthropic names three ways of working with Claude:

- The API is for building agents and workflows.
- The Workbench is where developers test and refine prompts.
- Claude Code is an agentic tool that developers use to work with Claude directly from their terminal, handing it tasks from code migrations to bug fixes.

Anthropic says that developers who integrate Claude's capabilities into their apps can deliver production-grade agents faster. The API and the Workbench serve a developer who is building an agent, while Claude Code serves one who wants to delegate coding work.